Storage is tight in the database behind a tenant-maintenance chatbot, so its developer plans to save only the summary text that Claude returned, fix a clumsy sentence in it, and discard the long string beside it.

Both steps break the rule for on-demand compaction, a beta Claude API feature that uses the `compact-2026-09-04` header. The `compaction` block it returns has three fields:

```json
{
  "type": "compaction",
  "content": "Summary of the conversation: the tenant reported a leaking tap...",
  "signature": "EuYBCkQY..."
}
```

The `content` field is the summary in readable text, and `signature` is the long string. Later requests must send the block just as the API returned it, with the signature intact and the wording untouched. The database should therefore hold the whole block, and each request that carries it includes the beta header.